The lead's `system` prompt in a Claude Managed Agents (beta) multiagent session can lay out a whole code-review workflow. The lead, the agent that coordinates the specialists, is told to:

1. Make the change itself.
2. In parallel, send the changed paths and invariants to three reviewer threads, and the module path and test command to a test writer.
3. Merge and de-duplicate the reviewers' findings.
4. Check each finding against the code before acting on it.
5. Fix, then have the test writer re-run.

The prompt also reserves design decisions and the final summary for the lead. The three reviewer threads come from one rostered agent spawned several times.